**RFC 7523 JWT flow on a Claude Tag Bundle credential: which fields are mandatory?**

Set `auth.type` to `"oauth2_jwt_bearer"` in the Claude API's beta Create Bundle Credential endpoint. Claude Tag obtains an access token with a signed JWT and sends that token. Four more fields are required:

- `audience`: the JWT's `aud` claim
- `issuer`: the JWT's `iss` claim
- `private_key`: an RSA private key in PEM format, which must be unencrypted and is never returned
- `token_endpoint`: the HTTPS URL that trades the JWT for an access token

```json
{
  "auth": {
    "type": "oauth2_jwt_bearer",
    "audience": "https://auth.example.com",
    "issuer": "my-client",
    "private_key": "<unencrypted RSA PEM key>",
    "token_endpoint": "https://auth.example.com/token"
  }
}
```